**The `thinking_modified` 400**

`thinking_modified` concerns the text inside a `thinking` block, not the conversation around it. The Claude API returns it as its own 400 error, with the wording "cannot be modified", when a replayed block's text differs from what the API originally returned. Truncating, summarizing, and re-wrapping the text are examples, and stores that trim or reformat thinking text are the place to look. Store thinking blocks byte for byte and replay them the same way.